A Model Context Protocol (MCP) server on version 2026-07-28 does not have to choose between sending requests for the client to fulfill and sending a state string. One result can include both. In the schema's example, `resultType` is `"input_required"`, the `inputRequests` map pairs an `elicitation/create` request with a `sampling/createMessage` request, and the state field appears alongside them:

```json
"requestState": "eyJsb2NhdGlvbiI6Ik5ldyBZb3JrIn0"
```

The rule demands at least one of the two fields, so carrying both is a valid `InputRequiredResult`.